**Matching by ID, not by position**

A call's ID is what connects a tool call to its result in a Claude Managed Agents (beta) session with async tools. Because the setting lets the agent keep working and answer messages while a call runs, other events can come between the call's event and the result event. A client that reads the next event on the stream as the result has to switch to looking up each result's call by ID.